Records returned by the Claude Code Analytics API are not one per person. Each covers a single combination of dimension values, the descriptive fields such as `terminal_type`, `customer_type`, `subscription_type` and `is_remote`. An actor, meaning the user or API key that performed the Claude Code actions, can therefore appear in several records for the same day. Its daily totals come from adding those records together. Reading only the first record for an actor can understate that actor's activity.